A reviewer at an online furniture store receives a pull request that changes the AWS KMS key policy for the store's Claude-based product search. It mentions an AWS account number she doesn't recognize, and she asks the developer who gets access and what they may do.

The statement under review is `AllowAnthropicCMEKCrypto`, used for customer-managed encryption keys (CMEK) on Claude Platform. In the version that limits the key to specific workspaces, its grant reads:

```json
"Effect": "Allow",
"Principal": {
  "AWS": "arn:aws:iam::915198916910:role/anthropic-cmek-client-us"
},
"Action": ["kms:Encrypt", "kms:Decrypt"],
"Resource": "*"
```

The principal is the `anthropic-cmek-client-us` role in account `915198916910`. This statement allows two actions, `kms:Encrypt` and `kms:Decrypt`, with `Resource` set to `"*"`. Its `Condition` block then ties the grant to the store's Anthropic organization ID and to the compartment IDs that identify the permitted workspaces.